Mei runs QA for an online booking product. Her team asks Claude to make code changes in Slack threads through Claude Tag, and an admin has just turned on automatic security review for the channel. She wants to know when the check runs and where she would see anything it finds.

That review comes from **Security Guidance**, Anthropic's plugin that has Claude check the code it writes. It examines the code changes in the session's repository at three moments: when Claude commits, when Claude pushes, and when Claude finishes a reply. It looks for vulnerabilities such as injection, cross-site scripting, and hardcoded secrets.

Claude then either addresses the findings or reports them in the thread, so the Slack thread is where Mei reads about reported problems. A finding doesn't stop the commit or push; the plugin only flags problems and suggests fixes.